**Q: I'm adding prompt caching to a Haiku-based support bot on the Claude API. What do storing and reusing the shared prefix cost?**

The answer depends on the Haiku version and, for Claude Haiku 5.5, on prompt size. Storing a prefix is a cache write, to either the 5-minute or the 1-hour prompt cache. Reusing it is a cache hit, which also refreshes the prefix. Rates in USD per million tokens:

| Model | 5-minute write | 1-hour write | Cache hit |
| :-- | :-- | :-- | :-- |
| Claude Haiku 5.5, prompts up to 100,000 tokens | $0.125 | $0.20 | $0.01 |
| Claude Haiku 5.5, prompts over 100,000 tokens | $0.625 | $1 | $0.05 |
| Claude Haiku 4.5 | $1.25 | $2 | $0.10 |

Each Haiku 5.5 caching rate is five times higher once the prompt exceeds 100,000 tokens.